On a small events team, Kenji has assembled the fields for a video join token in his Next.js app but doesn't know which library or algorithm should sign it.

The Next.js API route example in the Zoom plugin's `ui-toolkit/web` skill (anthropics/knowledge-work-plugins) signs the Zoom Video SDK JWT with the `jsrsasign` library, using `HS256`. It reads the credentials from the environment variables `ZOOM_VIDEO_SDK_KEY` and `ZOOM_VIDEO_SDK_SECRET`, keeping the secret on the server as the skill requires.

```typescript
import { KJUR } from 'jsrsasign';

const ZOOM_VIDEO_SDK_KEY = process.env.ZOOM_VIDEO_SDK_KEY;
const ZOOM_VIDEO_SDK_SECRET = process.env.ZOOM_VIDEO_SDK_SECRET;

const oHeader = { alg: 'HS256', typ: 'JWT' };

const signature = KJUR.jws.JWS.sign(
  'HS256',
  JSON.stringify(oHeader),
  JSON.stringify(oPayload),
  ZOOM_VIDEO_SDK_SECRET
);

return NextResponse.json({ signature });
```

Here `oPayload` is the object holding Kenji's token fields, with the key in `app_key`. Both header and payload are passed as JSON strings, and the route returns the signed token as `{ signature }`.